# Design note: trust boundaries for Claude Security scans outside a session

**Scope.** The Claude Security plugin for Claude Code can run its vulnerability scan from a shell or from GitHub Actions, as well as in a Claude Code session. This note records what each outside path changes.

**Shell path.** The `claude-security` command, which comes with the plugin, scans the folder where it is started and leaves the scan report there. The scan runs in the plugin's sandbox, which is available only on Linux. Three points affect which controls hold:

* The repository's `.claude/` settings and hooks aren't loaded, so deny rules kept there have no effect.
* Inside the sandbox, the organization's server-managed settings don't apply.
* With `--no-sandbox`, the scan runs in Claude Code's auto mode with the access of the user who started it.

**GitHub Actions path.** On a pull request, the job scans the change, posts a review with suggested fixes, and can block the merge; a scheduled scan of the whole repository is also possible. The risk comes from the branch contents. A person who adds text or code to a pull request's branch can steer the scan, have it run that code, and make it send model requests on the job's credential. The job therefore suits only repositories where everyone who can push is trusted. For a pull request from a fork, the job fails by default.

**Disclosure.** In a public repository, three outputs can disclose a live vulnerability: the review, the job summary, and the job's report artifact. Findings that have to stay private call for a scan in a Claude Code session.